A chemistry lab's agent has a tool that triggers an instrument run lasting about ten minutes. The run is cut short when the SDK's helper executes the tool, and the developer wonders where the clock comes from.

In Claude Managed Agents with async tools (beta, header `managed-agents-2026-04-01`), calls made from scripts keep their time limits. For tools other than `bash` and MCP tools, the limit depends on what runs them. When `EnvironmentWorker` or the session tool runner runs the tool, the limit is 325 seconds in the latest version of the SDK, well short of ten minutes.

A custom tool call that your own code answers, using neither helper, has no time limit of its own. For the instrument, define a custom tool, handle its call in the lab's code, and send the result when the run completes.